`paused_reason` sits inside the `status` object that the pause endpoint of a self-hosted Claude Managed Agents server returns with the agent. It records the reason type, who paused the agent, and when. In this response, `status.type` is `pausing`; it later turns to `paused`, usually within 30 seconds.

```json
"status": {
  "type": "pausing",
  "paused_reason": {
    "type": "manual",
    "paused_by": { "type": "api_actor", "api_key_id": "server" },
    "paused_at": "2026-11-30T19:47:31.371070Z"
  }
}
```